**`handle_computer_action`: a Python dispatcher**

`handle_computer_action` is an example Python function for Claude Platform's computer use toolset, `computer_toolset_20260801`. It receives a member name (the action Claude requested) with its input and selects the code to run. `capture_screenshot`, `click` and `type_text` are helper functions that you write for your environment.

```python
def handle_computer_action(name, tool_input):
    match name:
        case "screenshot":
            return capture_screenshot()
        case "left_click":
            return click(tool_input.get("coordinate"))
        case "type":
            return type_text(tool_input["text"])
    raise ValueError(f"Unknown or unimplemented member: {name}")
```

Any member without a `case` falls through to the `ValueError`. Only three of the 17 members are covered here, so add branches as needed.